**Worked Example: A First Analysis of a Private Repository in a Claude Project**

Priya wants Claude to explain how request authentication works in her team's private repository. She uses Claude's GitHub integration, which adds repository files and folders to a project, a workspace whose chats share background documents. Her project is private, which is required: a shared project can't take repository content.

**Step 1: The repository is refused.** In project knowledge she selects **+**, then **GitHub**, and pastes the URL. The dialog says "Claude cannot access that resource." The message means Claude failed to reach the repository. Priya knows that it exists, so the probable cause is that it's private and Claude lacks access so far. She follows the **here** link to the Claude GitHub App installation page, grants access to that one repository, and picks it a second time.

**Step 2: A small selection.** The file browser opens. Priya begins with a small subset of the codebase, because a modest first selection lets her see how Claude interprets her code. She chooses the authentication folder and the configuration file it depends on. These files are central to her question, and leaving out unrelated folders helps her stay within token limits. She selects **Add files**.

**Step 3: A question and a follow-up.** She asks, "Explain how request authentication works in this repository." One part of the answer, about expired tokens, is unclear to her. The recommended response to an initial answer that needs clarification is a follow-up question, so she asks, "Which function rejects an expired token, and what does it return?"